Claude Code's permission prompts were approved by users 97% of the time, a rejection rate of only 3%, Anthropic reported in August 2026. When Claude presented a plan for approval, by comparison, users rejected 39% of them. Anthropic acknowledged that most prompts are likely for safe, routine commands, but argued that an approval rate that high suggests many users click through reflexively rather than reviewing each command.